**Announcing a new tool set inside `messages[]`**

When an application switches modes and wants Claude to lose one tool or gain another, it records the change in the conversation history. It appends a `{"role": "system", ...}` message to `messages[]` and puts a content block in it, as in this Python example:

```python
{"role": "system", "content": [
    {"type": "tool_removal", "tool": {"type": "tool_reference", "name": "get_weather"}},
]}
```

Losing a tool is written as `tool_removal` and gaining one as `tool_addition`. Both belong to mid-conversation tool changes, a Claude API beta that requires a beta header and is unavailable on Claude Sonnet 5.